**Do I have to parse the response text to work out why a Claude request was declined, or is there a proper field for that in Java?**

Structured fields exist. Every response from the Claude Java SDK has a `stopReason()`, and when it equals `Optional.of(StopReason.REFUSAL)`, the response also includes `stopDetails()`. Expect Optionals at two levels: `stopDetails()` itself is an Optional, and the `category()` and `explanation()` inside it are Optionals as well. Unwrap each one with `.ifPresent(...)`:

```java
if (response.stopReason().equals(Optional.of(StopReason.REFUSAL))) {
    response.stopDetails().ifPresent(details -> {
        details.category().ifPresent(category -> System.out.println("Category: " + category));
        details.explanation().ifPresent(explanation -> System.out.println("Explanation: " + explanation));
    });
}
```

Compare against `Optional.of(StopReason.REFUSAL)` rather than the bare constant, because the stop reason is wrapped too.